A shell script that calls the Claude Tag API and a Terraform configuration that calls it share one name on Claude Platform: both count as your pipeline. When an organization wants that code, rather than people editing in claude.ai or Slack, to be the main source of Claude's settings, an owner turns on Claude Tag read-only mode. Only Claude Enterprise organizations can use the API, and it is currently a beta.